**Q: One HTTP client serves both Claude Opus 5 and Claude Fable 5.2 and attaches `fast-mode-2026-02-01` to everything. Do I need to split it per model?**

You can leave it shared. Claude Fable 5.2 doesn't need that beta header for `speed: "fast"` in Messages API requests on the Claude API, but requests that include it keep working.

Be careful about removing it globally, though. Fast mode on Claude Opus 5 is in research preview and does need `fast-mode-2026-02-01`, so stripping the header from the shared client would take it away from the model that depends on it. Once no Claude Opus 5 fast mode traffic goes through the client, the header can go.